"Eligible (qualified)" is the label that strict tool use carries for zero data retention (ZDR) on Claude Platform. Strict tool use is the `strict: true` tool setting that makes Claude's tool inputs match a JSON Schema. The word "qualified" means that the eligibility is not unconditional: restrictions apply to Covered Models, and although prompts and Claude's outputs are not stored, the JSON schema is cached for up to 24 hours since last use.